Who decides how Claude acts in a Slack channel that sets nothing itself? Two levels do: the channel's workspace, and the organization, whose owner picks Slack defaults in claude.ai. A channel draws on both by default, which is inheritance of Claude Tag settings. Anyone working with the Claude Tag API (beta, Claude Enterprise organizations only) should not touch a setting on a channel meant to track those levels.